Something is off in the answers from Hannah's library catalog assistant, and she wants a printed trail of what Claude said and which of her Go functions it asked for, with what arguments.

The `All()` method of the Anthropic Go SDK's `BetaToolRunner` gives her that view. The runner, created with `client.Beta.Messages.NewToolRunner`, drives the loop between Claude and the tools, while `All()` iterates over each message in the conversation. Every message has a `Content` list of blocks, and `block.AsAny().(type)` sorts them by kind. An `anthropic.BetaTextBlock` carries `Text`, and an `anthropic.BetaToolUseBlock` carries the tool's `Name` and `Input`.

```go
for message, err := range runner.All(ctx) {
	if err != nil {
		log.Fatal(err)
	}
	for _, block := range message.Content {
		switch b := block.AsAny().(type) {
		case anthropic.BetaTextBlock:
			fmt.Println("[assistant]:", b.Text)
		case anthropic.BetaToolUseBlock:
			fmt.Printf("[tool call]: %s(%v)\n", b.Name, b.Input)
		}
	}
}
```